**How to Research an Energy Question with the Ask Analytics Connector**

These steps describe using Ask Analytics, the connector between Claude and Rystad Energy's analytics library.

1. **Confirm your access.** You need an active Rystad Energy subscription, and that subscription must carry the Ask Analytics entitlement.

2. **Sign in.** Use the Rystad credentials that you already have.

3. **Find out how current the library is.** Ask Analytics can report when the library was last synced. That date tells you how up to date the material is, which matters most when your question concerns recent publications.

4. **Ask your question.** The Claude marketplace listing for Ask Analytics offers three typical examples:
   - "What has Rystad published on floating offshore wind costs this year?"
   - "Summarize Rystad's view on Brent price drivers for 2027 with sources"
   - "Which recent reports cover LNG supply in Asia?"

5. **Narrow by date if it helps.** The connector searches for documents by query, and date filters are optional. The floating offshore wind example, which asks only about "this year", is the kind of question where a limit on dates is relevant.

6. **Review what comes back.** For the relevant Rystad Energy documents that it finds, the connector returns both their key content and their metadata.